Setting a short expiration on an API key, or using Workload Identity Federation, is what Anthropic advises alongside address-based restrictions. The reason is that restricting keys to approved network addresses limits location only and leaves duration untouched. This advice accompanies the IP allowlist, the beta feature in the Claude Console that, in Anthropic's words, "limits where a key works but not for how long."